The demo `getUser` function, which supplies identity in the Chat SDK × Claude Managed Agents quickstart, accepts every caller as one shared user named `local`. The quickstart's `skill.md` calls this "exactly right on `localhost` and exactly wrong anywhere else". Anyone able to reach the port can run research turns billed to the owner, list the owner's sessions and replay their transcripts. Because of that exposure, `src/main.ts` binds the server to loopback, `127.0.0.1`, by default.